Before asking Claude for a summary through on-demand compaction (beta header `compact-2026-09-04`), confirm that the history is ready. Pending tool results for the final `assistant` turn must be sent first, or the API answers 400. On models with preserved thinking, a thinking block that fails the prefix check also brings a 400, worded `bound to a different conversation`, which your code should handle before compacting. An empty list, or any list lacking both `user` and `assistant` content, needs at least one such message, and its 400 is `compaction_nothing_to_summarize`.